**The `Agent Performance Metrics` panel**

`Agent Performance Metrics` is the panel whose appearance marks a successful tau2-bench smoke test in Anthropic's "Picking the Right Model" workshop. The workshop's setup guide defines success as the process exiting cleanly and printing that panel. In the one-task run, `Average Reward` will be 0.0 or 1.0 depending on the task draw, and either value is fine because the test only checks that the wiring works. The guide counts a failure only when the process errors out or no metrics panel appears.